Reviewers can apply the wrong yardstick to a project in four common ways. They may ask a fundamental biology study how widely it will be used, ask a tool what it taught us about biology, demand broad generality from deep but specific basic science as if both evaluation axes were required, or expect immediate impact from long-term fundamental research. Anthropic's bio-research plugin catalogs these as metric mismatches, each with a solution, in Phase 6 of the Optimization Function Selection reference of its scientific-problem-selection skill.